A dropped part or a single mis-load, if it is genuinely a one-off, puts just that part in question. A material lot reaches much further: every part made from it is suspect, possibly across several work orders and several weeks. A single setup run without an intervening tool change puts the entire run from that setup under suspicion. These cases come from working outward from the suspected cause, which is how the `ncr-writeup` skill in Anthropic's Claude for Manufacturing plugin determines suspect scope.